**Q: Firewall allowlist for in-app AWS sign-in with Claude Desktop on Bedrock. Which hosts?**

With Claude Desktop on 3P (third-party inference) and Amazon Bedrock, the in-app AWS sign-in flow and its token refresh reach two IAM Identity Center endpoints. Substitute the region you set as `inferenceBedrockSsoRegion`:

```
oidc.<sso-region>.amazonaws.com
portal.sso.<sso-region>.amazonaws.com
```

Once the SSO keys are set, both hosts appear automatically in the **Egress** section of the in-app configuration window. An allowlist built from that output already covers them. The browser step of sign-in also reaches your AWS access portal (`*.awsapps.com`) and, if Identity Center is federated, your external identity provider. The Identity Center region may differ from your Amazon Bedrock region, so use the SSO region in these hostnames.